Kenji teaches an evening course on building with AI services and is preparing a slide on switching Claude Opus 5.5 to its speed option. Half his students write Python, and the others work in Microsoft's cloud, so he wants the identifier each group would recognize.

Anthropic's changelog entry on fast mode for Claude Opus 5.5 leaving research preview includes an illustration with both. A Python code card sets the speed parameter on Opus 5.5:

```python
speed="fast"
```

Beside it, a JSON body for Microsoft Foundry uses the name `claude-opus-5-5-fast`. Kenji can put the `speed="fast"` setting on the Python side of his slide and `claude-opus-5-5-fast` on the Foundry side. His Foundry students should also know that Opus 5.5 fast mode reached Claude in Microsoft Foundry for deployments hosted on Azure.